**Which plans and devices have Claude's live translation?**

*I assumed live translation works anywhere Claude for iOS runs. Was planning to use my iPad. OK?*

Plan on a phone instead. On iOS, live translation is iPhone only. It is also available in Claude for Android. The feature, which lets two people who speak different languages talk in person through one shared phone while Claude displays and speaks each translation, is currently in beta.

Your subscription matters as well: the beta is offered on the Pro, Max, and Ultra plans. If you have one of those three plans and either an iPhone or the Claude for Android app, you meet the requirements.